GoPlus AgentGuard, an AI-agent security framework offered as a plugin in the Claude plugin marketplace, comes with a set of detection rules. Its listing gives the count as "20+" and names three kinds of threat that the rules cover: dangerous commands, secret exfiltration and risky on-chain actions. The listing doesn't state an exact number of rules or break the total down by category.